`anthropicFamilyTier` is an enum attribute of an `inferenceModels` entry in Claude Desktop on 3P. It names the Claude tier that the model stands in for: `sonnet`, `opus`, `haiku`, `fable` or `mythos`. A tier alias such as `opus` then uses that model. If several models share one alias, the boolean `isFamilyDefault` marks the model it resolves to; otherwise the first one listed is used.

```json
[{"name": "claude-opus-4-8", "anthropicFamilyTier": "opus", "isFamilyDefault": true}]
```